Researchers who want to keep working with Claude Opus 4.1 after its retirement have a way to ask for it. Requests to the model's ID, `claude-opus-4-1-20250805`, now fail with an error on the Claude API, but Anthropic's Aug 5, 2026 changelog entry said that ongoing access can be requested through the External Researcher Access Program.